**A booking confirmation returned to Claude as a string (Python)**

Confirming a new meeting to Claude can be as simple as serializing an ID, a status and the title:

```python
return json.dumps({"event_id": "evt_123", "status": "created", "title": title})
```

That line ends an example function annotated `-> str`, whose parameters are `title: str`, `start: str`, `end: str`, `attendees: list[str] | None = None` and `recurrence: dict | None = None`. A one-line docstring summary and an `Args:` entry for every parameter explain what it does. The function is `create_calendar_event`, decorated with `@beta_tool` so that the beta tool runner in the Anthropic Python SDK can execute it.